Swim coaches paste a season of practice logs into a training planner and want very long plans back. The developer also wants to know what ended each plan. This Python function for the Claude Messages API covers both:

```python
def get_max_possible_tokens(client, prompt):
    response = client.beta.messages.create(
        model="claude-opus-5-6",
        messages=[{"role": "user", "content": prompt}],
        max_tokens=20000,
    )

    n = response.usage.output_tokens
    match response.stop_reason:
        case "model_context_window_exceeded":
            print(f"Generated {n} tokens (context limit reached)")
        case "max_tokens":
            print(f"Generated {n} tokens (max_tokens reached)")
        case _:
            print(f"Generated {n} tokens (natural completion)")

    return next((block.text for block in response.content if block.type == "text"), "")
```

The `stop_reason` field separates three cases. `model_context_window_exceeded` means the context limit was reached, giving the most output possible for that input. `max_tokens` means exactly the requested amount was generated. Any other value is reported as natural completion.

The limit stays at 20000 because the Python SDK requires streaming for `max_tokens` above about 21k. No input token count is needed.